Left unconfigured, the `ant` CLI worker in self-hosted Claude Managed Agents (beta) works in whatever directory it was started from, waits 60 seconds on an idle session, runs one tool call at a time, and writes plain text logs. Those behaviors map to `--workdir .`, `--max-idle 60s`, `--max-concurrent-calls 1` and `--log-format text`. A pipeline that ingests structured logs needs the JSON format instead:

```bash
ant beta:worker poll --log-format json
```